A software team lead plans a March 2027 release and depends on Claude finishing long coding tasks in the desktop app. He has heard of a February change and wants to know what his developers could notice.

His team uses Auto mode in Claude Desktop on 3P with Microsoft Foundry as the third-party inference provider. In that mode a safety check reviews Claude's actions and blocks risky ones. Claude Code's built-in check, which steps in when the provider doesn't review, ends on February 16, 2027, at 10 AM Pacific Time (18:00 UTC).

From then on, the outcome depends on the provider's review. Sessions that get it work as before. An action that needs a review and doesn't get one either waits for a user's approval or doesn't run. He should ask the administrator to test each selectable model and update devices to 19.9903.1 or later before that date.